A developer maintaining a recipe recommendation app keeps a feature sheet that lists, for each Claude API capability in use, its release status and data retention eligibility. The app has just started checking prompt size before sending requests, and the row for that step is blank.

The step uses token counting, the `messages/count_tokens` endpoint that reports how many input tokens a message contains before it goes to Claude. Its status on Claude Platform is stable. It is also eligible for zero data retention, abbreviated ZDR, with one condition attached: restrictions apply to Covered Models. An accurate entry therefore has two parts, the eligibility and the restriction. Writing only "ZDR eligible" would drop the condition, so the developer records both and checks whether the model named in the app's counting requests is among the Covered Models.